During code review at a dog-walking scheduler, someone notices that the function renewing Claude logins has no failure branch. Its author explains that dead accounts will be cleaned up "once Anthropic tells us they've left."

That message never comes. In Sign in with Claude, a beta whose endpoints and behavior can change, Anthropic doesn't notify an app when a sign-in connection ends. A sign-in connection is the lasting link between the app and a user's Claude account, and the silence applies whether the user unlinked on claude.ai or the link ended some other way.

Because the scheduler stores refresh tokens, its refresh code needs a branch for `invalid_grant`. That branch marks the user as signed out and sends them to sign in again with offline access. If tokens are kept on each device, the user should start the sign-in, because it ends their tokens on other devices.